A third-grade teacher keeps getting fraction worksheets where ruled lines cut through the area for drawing, while the written questions leave only a thin blank strip. He asks how much room, and what kind, each answer should get.

The `k12-lesson-plan-creation` skill, included with Claude for Teachers and kept in anthropics/k12-teacher-skills, says writing room should be age-appropriate: the younger the writer, the more room. Students need lines when the answer is composed sentences, and the rule of thumb is that K–5 gets ruled lines. Math work space stays open, because computing, drawing and partitioning need a blank surface. A math question that asks for a written explanation gets lines like any other writing task. Answers written in table cells, on number lines or on graphs need no lines. His students would partition shapes in open space and explain on lines.